**A misleading test of what an agent kept**

Checking an agent's final context for a detail can overstate how much survived summarization. If the agent read a file again after its history was condensed, the detail shows up even though the summary dropped it. An accurate measurement looks only at what the summary preserved. For compaction in the Claude API, the beta `compact_20260112` context edit, that means examining the summary carried in the `compaction` content block rather than whatever the window holds when the run ends.